**"Misgrounded citation": meaning?**

The term comes up in the privilege-log-review skill of Anthropic's claude-for-legal litigation-legal plugin, where it names a particular failure mode. The cite exists and the passage exists, yet the passage doesn't support the proposition as stated. A rule that covers one element of a two-part privilege claim and is offered for both parts would be misgrounded in this sense. The skill says the hardest errors are partial support, and its method for finding them is to read the proposition, read the cited authority, and compare the two element by element.